# Briefing: Version Risks in the Zoom Video SDK Flutter Package

The Zoom plugin is a partner-built Claude plugin in Anthropic's knowledge-work-plugins repository, made for planning, building and debugging Zoom integrations. Its Video SDK skill includes Flutter troubleshooting notes titled "Deprecated and Contradictions", which list inconsistencies observed in freshly crawled docs and reference pages and in a local package archive. Two of those observations concern version numbers.

**The archive disagreed with its own contents.** According to the notes, the filename of the local Flutter package archive indicated `2.4.0`. Inside it, `pubspec.yaml` and the changelog content showed references to `2.3.10`. The notes respond by advising developers to treat the archive's name and the package metadata as independent of each other, and to verify the actual package version fields before rollout.

**The documentation may be older than the code.** Some Zoom docs, the notes report, mention package versions and setup patterns that may lag the current wrappers. The notes also describe the API reference as very large and highly version-sensitive, naming helpers, enums and errors as the parts affected. Their recommended action has two parts: pin the versions that have been tested, and maintain an internal compatibility matrix, meaning a team's own record of which versions work together.

The two recommendations fit together in practice. Pinning requires knowing which version was really tested, and in the recorded case a version read from the filename (`2.4.0`) would have differed from one read from `pubspec.yaml` (`2.3.10`). Checking the version fields first gives the pin and the matrix entry a verified number.